Sending more instructions will not restart a Claude Managed Agents session that has paused on its spending budget. A session in that position takes only settle events, unlike an ordinary `running` or `idle` session, which queues whatever the client sends. Two actions resume the work: altering the session's budget, or taking the budget off altogether. An application can tell that this is the pause it is dealing with from the value `budget_reached`.